**Moving around a document and filling fields in the view-pdf skill: what are the actions?**

Both are done through the `interact` tool of the view-pdf skill, part of the pdf-viewer plugin in Anthropic's anthropics/knowledge-work-plugins repository. There are five navigation actions. `navigate` takes a page, `search` takes a query, `find` takes a query and is silent, `search_navigate` takes a matchIndex, and `zoom` takes a scale between 0.5 and 3.0.

Forms have a single action, `fill_form`, which fills named fields. It receives a list in which each entry pairs a field name with a value:

```
fields: [{name, value}, ...]
```